**Q: What can a Workload Identity Federation rule on Claude Platform filter incoming tokens by?**

A federation rule decides which JWTs from your identity provider it accepts through its `match` block, which offers four matchers:

- `subject_prefix`, a string compared with the `sub` claim
- `audience`, a string looked for in the `aud` claim
- `claims`, a map of claim names to string values
- `condition`, a string holding a Common Expression Language (CEL) expression

You don't need all four, but at least one of `subject_prefix`, `claims` or `condition` has to be set. Anthropic checks every matcher that you populate, and the JWT is accepted only if it satisfies all of them. With `subject_prefix` and `claims` both filled in, a token that has the right subject but a different claim value is refused.